A brewery's taproom app relies on several Claude Managed Agents agents. To loop over them in Bash, its developer has been copying IDs out of list output into a text file, which goes stale whenever an agent is added.

The `ant` CLI, Claude Platform's command-line tool, can produce that list on demand. On a list endpoint, `--transform id` keeps only the `id` field of each result, and `--raw-output` drops the quotes. What remains is one bare ID on each line. The CLI is designed to compose with standard shell tooling, so `head` and `xargs` accept those lines with no cleanup:

```bash
# First ID only
ant beta:agents list --transform id --raw-output | head -1

# One follow-up command per ID
ant beta:agents list --transform id --raw-output \
  | xargs -I{} ant beta:agents:versions list --agent-id {} --format jsonl
```

The text file is no longer needed.